A documentation-search vendor sells to customers who run Claude through different clouds. Before building source-attributed answers into the product, the lead developer needs to know whether one approach will be available to all of them.

Search results, the `search_result` content blocks that let Claude cite your documents by source and title, have stable status on each of these platforms:

- Claude API
- Amazon Bedrock
- Amazon Bedrock (bedrock-runtime)
- Claude Platform on AWS
- Claude Models on Google Cloud (Anthropic managed)
- Claude Models on Google Cloud (Google managed)
- Microsoft Foundry

The feature is not in beta on any of them. It is also ZDR eligible, with the condition that restrictions apply to Covered Models. The vendor can plan its RAG (Retrieval-Augmented Generation) citation design around these blocks for customers on AWS, Google Cloud, Microsoft Foundry or the Claude API directly.